**Q: Say I'm a non-lawyer and tell /vendor-ai-review that no attorney has looked at the agreement yet. What happens then?**

You get a brief to bring to an attorney. The `/vendor-ai-review` skill in Anthropic's ai-governance-legal plugin (claude-for-legal repository) has Claude generate a 1-page summary covering:

- the vendor and the use case
- the key terms reviewed: data use, liability, auditability, model change and human review
- where the vendor's positions diverge from your policy
- what is being accepted
- what could go wrong
- what to ask the attorney

This step belongs to the gate before a signature recommendation, which Claude is told not to pass without an explicit yes that an attorney has reviewed the agreement.